The installation job finished cleanly, and a developer at a fitness-class booking service is ready to close the ticket. Two temporary credentials requested along the way still work, though.

After setup passes on a Claude Enterprise MCP tunnel, some work remains:

* Finish any install or procedure that setup interrupted.
* Have an Owner (Owner or Primary Owner) revoke each setup token obtained for this install, under **Setup tokens** on the tunnel's page, unless it's already revoked.
* On Helm, delete any `tunnel-setup` Secret.
* Check the tunnel's certificate authorities (CAs).

Timing matters for the last item. If setup added a CA, or the procedure you're following goes on to serve a new certificate, check after that certificate is served. Otherwise, check now. Then, unless setup interrupted a CA replacement, see whether to switch to a CA that setup added. Research preview tunnels need release 3.0.0 or later.